A publishing house's operations team plans to glance at its storage bucket every other week, reasoning that any deadline begins once somebody opens an item. The bucket serves a workspace used for an internal manuscript-tagging tool.

With Enterprise Frontier Safeguards (EFS, in beta) on Claude Models on Google Cloud (Anthropic managed), the clock starts earlier. A team has 7 days to respond to a Safety Case, counted from the moment Anthropic sends it. A check every two weeks could let the whole window pass before anyone notices the case.

Monitor the bucket selected under **Safety Case and Transcript storage** so that new cases are seen promptly. Anthropic Human Review is always off with EFS, which leaves the review of Safety Cases to your own team.